**Q: What does the JSON look like after I archive a service account with the Claude API? I'd like to log who archived it and when.**

The Archive Service Account endpoint, `POST /v1/organizations/service_accounts/{service_account_id}/archive`, returns a `ServiceAccount` object. Here is an example HTTP 200 response:

```json
{
  "id": "svac_01SDCCSbTxrXDpWc1phhtcfK",
  "archived_at": "2019-12-27T18:11:19.117Z",
  "archived_by_actor_id": "archived_by_actor_id",
  "created_at": "2024-10-30T23:58:27.427722Z",
  "created_by_actor_id": "created_by_actor_id",
  "description": "description",
  "name": "ci-deploy-bot",
  "organization_role": "admin",
  "type": "service_account",
  "updated_at": "2024-10-30T23:58:27.427722Z",
  "updated_by_actor_id": "updated_by_actor_id"
}
```

For your log, read `archived_at` and `archived_by_actor_id`, along with `id` and `name` to identify the account. Creation and update have matching pairs: `created_at` with `created_by_actor_id`, and `updated_at` with `updated_by_actor_id`. The remaining fields in the example are `description`, `organization_role` (here `admin`) and `type`, which is `service_account`. Re-archiving the same account returns its original `archived_at`.